Two colleagues reviewing a Claude API integration raise separate concerns. The accountant cares about the total bill for the month, and the backend developer cares about how many requests and tokens can go through in a busy minute. Different controls answer each concern. The cap on monthly cost is the spend limit, whereas the caps on requests and tokens per minute are the rate limits.